The Meeting SDK Bot (Linux) guide in the Zoom plugin for Claude lists these among its prerequisites:

- Zoom Meeting SDK v5.15+ (Linux)
- Meeting SDK JWT credentials, meaning an SDK Key and Secret
- A Server-to-Server OAuth app or an OAuth app for REST API access
- The REST API scopes `meeting:read` and `user:read`

A third scope, `meeting:write`, is optional and applies if the bot triggers meetings.